**Q: Overage on plan API credits just rolls onto my Claude Ultra bill, yes? That's how my phone plan works.**

It doesn't work that way here. API usage is never charged to your Claude plan, whether that plan is Max, Ultra, or Team. When the linked Claude Console organization has no credits left, neither included nor purchased, Claude API requests stop, and they stay stopped until your next monthly API credits arrive.

To avoid waiting, open the Billing page in the Console (`platform.claude.com/spending/billing`) and either purchase credits or turn on auto-reload. Organizations invoiced through Anthropic sales are the exception: their usage beyond the plan's API credits is billed as usual.